**`backgroundColor` over a backdrop in a Claude Code mod's message style**

`backgroundColor` is a box property in the `style` object that a Claude Code mod passes to `$.theme.set` to style messages in the Claude Desktop app's Code tab. It matters when the theme also has a backdrop: there, a text color appears only on a background that is solid or nearly solid. Give `UserMessage` (your messages), `AssistantMessage` (blocks of text in Claude's replies), and `ToolUse` (tool call rows) a solid `backgroundColor` wherever their text is colored. That includes text colored indirectly through the `Text` or `Heading` keys.